**The response has a complete tool call with valid arguments, yet `stop_reason` isn't `tool_use`, it's `refusal`. Is the Claude API call still good to execute?**

No, leave it unexecuted. On the Claude Messages API, a refusal can land after a `tool_use` block (the block in which Claude asks your code to run a tool) has been fully written. The block looks finished, but the response as a whole was declined, and `stop_reason: "refusal"` takes the place of the `stop_reason: "tool_use"` that you would otherwise get.

Read `stop_reason` before dispatching any tool. When it's `refusal`, skip the call and discard the blocks in `content`, since the output of a refused response is incomplete.